While tidying a repository before a release, a backend developer spots a hidden folder that nobody on her team remembers creating. A colleague had recently compared their cloud provider with Amazon's, and she wonders whether it is safe to remove.

The folder is named `.migration`. Migration to AWS, a plugin listed in the Claude plugin marketplace on claude.com, may generate it while assessing a move to Amazon Web Services (AWS). According to the listing, the folder contains comparison data and migration execution data. The user has two choices: delete it upon completion, or use it to migrate to AWS. If the colleague has finished the assessment and the team is staying with its current provider, deleting the folder is one of the options the listing names. If the team intends to go ahead with the move, the folder's contents can be used for the migration.